Defining tools, resources and prompts with MCP is taught in the Claude with Amazon Bedrock course on Claude Academy, along with accessing resources and using prompts in the client. Other lessons in the same group cover MCP clients, project setup, the server inspector and implementing a client. MCP is short for Model Context Protocol, and "Model Context Protocol" is the name of the section where these lessons appear.